# Code review: a TypeScript todo tracker for the Claude Agent SDK

The submitted loop keeps a `tasks` map for a progress display, fed by Claude's `TaskUpdate` calls:

```typescript
for await (const message of query({
  prompt,
  options: { maxTurns: 20, permissionMode: "acceptEdits", env: { ...process.env, CLAUDE_CODE_ENABLE_TODO_TOOLS: "1" } },
})) {
  if (message.type !== "assistant") continue;
  for (const block of message.message.content) {
    if (block.type === "tool_use" && block.name === "TaskUpdate") {
      const input = block.input as { taskId: string; status: string };
      tasks.get(input.taskId)!.status = input.status;
    }
  }
}
```

The `env` entry is right. From TypeScript Agent SDK v0.3.268, the Task tools are default only on Claude Opus 4.7, Claude Sonnet 4.6, Claude Haiku 4.5 and earlier models. Four changes are requested.

**1. Handle user messages too.** A tracker processes `tool_use` blocks when `message.type === "assistant"`. It also processes `tool_result` blocks, together with `message.tool_use_result`, when `message.type === "user"` and `message.message.content` is an array. New task IDs arrive through the second path.

**2. Do not trust `taskId` alone.** Streamed input keeps the raw key names that the model emitted. Use `input.taskId ?? input.id ?? input.task_id` for the ID. For the label shown during work, use `input.activeForm ?? input.active_form`, on `TaskCreate` as well as `TaskUpdate`.

**3. Treat deletion and unknown IDs separately.** An update with `status: "deleted"` removes the task from the map. Any other update for an ID that is not in the map is ignored. Widen the input type to make these fields optional, then:

```typescript
const taskId = input.taskId ?? input.id ?? input.task_id;
if (!taskId) continue;
if (input.status === "deleted") { tasks.delete(taskId); continue; }
const task = tasks.get(taskId);
if (!task) continue;
if (input.status) task.status = input.status;
const active = input.activeForm ?? input.active_form;
if (active) task.activeForm = active;
```

**4. Add `try`/`catch` around the loop.** This is a single-shot `query()`, which throws after yielding an error result. Hitting `maxTurns: 20` produces an `error_max_turns` result followed by an error containing `Reached maximum number of turns`. The Python SDK raises in the same situation.